**Q: We want to rotate the agent identity signing key on our self-hosted Claude Managed Agents servers. Nothing leaked, it's just scheduled. What order avoids broken calls?**

Publish first and sign later. Receivers, the MCP servers or gateways that verify your agents' JSON Web Tokens, check each token against the public keys you publish. For a planned change:

1. Publish the new key.
2. Wait until every receiver has it.
3. Switch your servers to signing with the new key.
4. Leave the old key published until the tokens it signed have expired.

The `published_key_files` setting is the one to look at for keeping the old key published. This overlap is only for planned changes. A leaked key is handled differently: you immediately publish a key set that contains only a new key.